# Review Checklist for a C++/CLI Wrapper Class

A C++/CLI wrapper lets C# code use a native C++ library. This checklist compares such a class with the patterns in the Zoom plugin's UI Integration Guide for Zoom Video SDK Windows (Anthropic's knowledge-work-plugins repository), where the template class is `ManagedWrapper` and its native pointer is `m_pNative`.

**Cleanup**

- The class declares both `~ManagedWrapper()` and `!ManagedWrapper()`. The first is the destructor, which corresponds to `IDisposable.Dispose`, and the second is the finalizer, which acts as the fallback.
- The destructor runs `this->!ManagedWrapper();` and then sets the disposed flag with `m_disposed = true;`.
- The finalizer tests `if (m_pNative)`, runs `delete m_pNative;` and resets the pointer with `m_pNative = nullptr;`.

**Strings**

- The header includes `<msclr\marshal_cppstd.h>` for string conversion.
- A managed `String^` headed for native code is converted with `msclr::interop::marshal_as<std::wstring>(param)`.
- A native `const wchar_t*` coming back is wrapped as `result ? gcnew String(result) : nullptr`, so a null result produces `nullptr`.

**Header hygiene**

- Where the class uses the Opaque void* Pointers pattern, the `.h` file stores native objects as untyped members such as `void* m_pNativeSDK;` and `void* m_pNativeSession;`.
- The `.cpp` file recovers the real type before use, as in `static_cast<INativeSDK*>(m_pNativeSDK)`, and stores a new object with `static_cast<void*>(session)`.
- Native SDK headers are included only in the `.cpp` file. According to the guide, these headers often carry complex dependencies, and keeping them out of the `.h` file avoids header dependency leaks and the compile errors that could otherwise reach consuming C# projects.